**Three kinds of secret compared under CMEK on Claude Platform**

Signing secrets, vault credentials, and request headers all hold sensitive values, yet customer-managed encryption keys (CMEK) treat them differently. The table shows which key encrypts each value and the settings around it.

| Secret | Feature | Key for the secret | Key for related data |
| --- | --- | --- | --- |
| Signing secret | Organization webhooks (beta) | Customer's key, if the Default Workspace uses a key | Name and description follow the same rule; endpoint URL, event types, and all other fields use Anthropic's key |
| Vault credential value, such as an OAuth token or client secret | Claude Managed Agents (beta) | Anthropic's key | Agent configurations, environments, webhooks, and sessions with their events use the customer's key |
| Request header value | OpenTelemetry destination | Anthropic's key | The destination's name and endpoint URLs also use Anthropic's key |

The two secrets under Anthropic's key share a property. Vault credential values and OpenTelemetry request header values are write-only, and the API never returns them in a response.

Vault credential values stand out within Claude Managed Agents, where the customer's key also reaches memory stores (beta), their memories and memory versions, and dreams (research preview).

Organization webhooks are tied to the state of one particular key. They stay available on the Claude API under CMEK. While Anthropic can't use the Default Workspace's key, however, any organization webhook endpoint that depends on the key loses its events.

The word "webhooks" appears in two rows. Webhooks that are part of Claude Managed Agents data are listed as encrypted with the customer's key, whereas organization webhooks are divided field by field.